An agent's wait stays unchanged even though Claude API responses often carry several independent tool calls: what should the developer inspect? Look at whether the handler iterates through the calls instead of running them concurrently, and whether the results travel back in separate messages or behind text, when they belong together at the front of a single user message. Confirm too that nothing in the code turns parallel calls off. Side effects or ordering requirements can justify keeping certain tools in sequence. Those checks decide whether parallel tool use shortens the wait.